A creative practitioner who wants to watch the whole decision process about AI use demonstrated, and then write a policy of their own, can do both in one Claude Academy lesson. It pairs a video that runs 12 minutes with an exercise named "Your Personal AI Use Policy". That lesson belongs to the AI Fluency for Creative Work course and is called "Putting It All Together".